**Am I right that the Euromonitor Passport connector for Claude can pull forward-looking numbers as well as historical ones, but only for the markets we subscribe to?**

Yes on both counts. The Euromonitor Passport connector, which brings Euromonitor International's market intelligence into Claude, accepts quantitative questions phrased in natural language. It can retrieve four kinds of numerical material: data points, statistics, historical series, and forward-looking figures. Past and forward-looking numbers are therefore both in scope. The limit is the subscription: retrieval covers the industries and geographies included in the user's Euromonitor Passport subscription, and that subscription has to be active and cover whatever the user intends to query.